**`stop_reason` values in a text editor tool workflow**

The `stop_reason` field of a Claude Messages API response tells the application why Claude stopped. Take a session in which `claude-opus-5-6` fixes a syntax error in `primes.py` with the text editor tool. The response asking to `view` the file has `stop_reason: "tool_use"`, and so does the one asking for a `str_replace` edit. The last response, a text explanation of the missing colon and its fix, has `stop_reason: "end_turn"`.